**ROUGE versus BLEU for Claude-generated summaries**

ROUGE and BLEU both score a Claude-generated summary against reference summaries, with different emphasis. ROUGE measures overlap with an expert-created reference, focuses primarily on recall, and is useful for evaluating content coverage. BLEU was originally developed for machine translation and can be adapted to summarization. It measures the precision of n-gram matches (matching short sequences of words), and a higher score indicates phrases and terminology similar to the reference.